**Q: I've mostly been reworking our login code. Can I just tell the cloud reviewer that in ordinary language, and will it then look only at those files?**

You can describe your work in plain words, but doing so doesn't narrow the review. Ultrareview, Claude Code's research preview cloud code review, accepts a description after the command:

```text
/code-review ultra check my auth changes
```

The review still covers your current branch, exactly the scope you'd get by running `/code-review ultra` with no argument. Claude keeps your text as a note, displays it in the launch dialog where you confirm the run, and relates the findings to it once they arrive.